A terminal assistant for data engineers sometimes misses the beginning of the agent's reply. Its Rust code sends the user's request to a Claude Managed Agents session and only then starts listening. The cause is ordering: a Managed Agents event stream delivers only events that occur after it is opened, so anything the session emitted in the gap is absent from it.

The fix in the Rust SDK, where these methods are beta, is to open the stream first, send the message second, and then read with `try_next()` and `match` on each event:

```rust
use anthropic::types::beta::sessions::events::{
    BetaManagedAgentsEventParams as UserEvent,
    BetaManagedAgentsStreamSessionEvents as Event, EventSendParams,
};

let events = client.beta().sessions().events();
let mut stream = events.stream(&session.id).await?;
let message = UserEvent::user_message("Write a script that merges two CSV files");
events
    .send(EventSendParams::builder().session_id(&session.id).events([message]).build())
    .await?;

while let Some(event) = stream.try_next().await? {
    match event {
        Event::SessionStatusIdle(idle) if idle.stop_reason.kind() != "requires_action" => break,
        Event::SessionStatusTerminated(_) => break,
        _ => {} // handle messages and tool calls here
    }
}
```